**Q: What is CorralData, exactly? I'm new to analytics tools and keep seeing the name next to Claude.**

CorralData is an AI analytics platform, and its Claude marketplace listing describes it as HIPAA-compliant. According to that listing, it unifies 600+ data sources into a single source of truth, so that data from many systems is brought together in one place. The kinds of sources that the listing names are EMRs (electronic medical records), CRMs (customer relationship management systems), ad platforms, POS (point-of-sale) systems and billing systems. The name shows up next to Claude because the marketplace offers a CorralData connector, which lets Claude query that unified data and work with CorralData's dashboards.